`ZoomVideoSDKNetworkStatus` is the network status enum of the Zoom Video SDK for Windows. As listed in the API reference of the partner-built Zoom plugin in anthropics/knowledge-work-plugins, it has five values that share the prefix `ZoomVideoSDKNetworkStatus_`. The first four are `Good`, `Normal`, `Poor` and `Bad`, and the fifth is `Connecting`.

```cpp
enum ZoomVideoSDKNetworkStatus {
    ZoomVideoSDKNetworkStatus_Good,
    ZoomVideoSDKNetworkStatus_Normal,
    ZoomVideoSDKNetworkStatus_Poor,
    ZoomVideoSDKNetworkStatus_Bad,
    ZoomVideoSDKNetworkStatus_Connecting
};
```